Picsart Media Studio, available in the Claude marketplace as a plugin, can edit and assemble videos. Its listing shows this with an example prompt under "Edit and Assemble Videos": "Join these three clips into a 9:16 video with a transition on every cut." That single request sets the number of clips, the 9:16 format, and where the transitions go.